**Q: I'm reading a Claude Managed Agents session's history to see which tool calls were approved. Can I trust every confirmation that shows up?**

Only some of them count. When you read a session's events with `events.list()`, treat a `user.tool_confirmation` as valid only if it has a `processed_at`. That event is the one a client sends to allow or deny a call whose `evaluated_permission` is `ask`.

This matters for custom tools, which your own application executes. If you find an `allow` confirmation without a `processed_at`, don't count it as approval to run the tool. Also skip any call that closed before you ran it, which you can tell from a result you didn't send or from the end of the call's thread.